**"All stale tickets closed" sounds like an outcome. Should I define it as one?**

*Weekly cleanup agent, Claude Managed Agents scheduled deployment.*

Start that run with `user.message` instead. `user.define_outcome` pairs a job with a rubric so that a grader can score the resulting artifact. An agent that files, escalates or closes tickets, or otherwise changes records in an outside system, leaves no artifact for the grader to score. Your `initial_events` would look like this:

```json
"initial_events": [
  {"type": "user.message", "content": [{"type": "text", "text": "Close the stale tickets."}]}
]
```

Runs that produce a report, a dataset or a PR are different and keep their outcome. Scheduled deployments are in beta under the `managed-agents-2026-04-01` header.